**A fresh SVN working copy for each session**

Adaeze administers an SVN repository for an embedded firmware team. The developers want each Claude Code session to begin in a clean checkout instead of sharing one folder.

A `WorktreeCreate` hook does this by replacing the git logic that Claude Code uses to make a worktree, which is an isolated working directory. The hook receives the worktree name in JSON on stdin and prints the path of the directory it created. Claude Code uses that path as the session's working directory. Adaeze puts this in `settings.json`, substituting her repository URL:

```json
{
  "hooks": {
    "WorktreeCreate": [
      {
        "hooks": [
          {
            "type": "command",
            "command": "bash -c 'NAME=$(jq -r .name); DIR=\"$HOME/.claude/worktrees/$NAME\"; svn checkout https://svn.example.com/repo/trunk \"$DIR\" >&2 && echo \"$DIR\"'"
          }
        ]
      }
    ]
  }
}
```

Here `jq` extracts the name, `>&2` sends the checkout output to stderr, and `echo` prints the directory path. She pairs it with a `WorktreeRemove` hook for cleanup at session end.